Browser-based AI carries risks, so a Team or Enterprise owner should study them before giving everyone access to the Claude in Chrome extension. The article "Use Claude in Chrome safely" covers the prompt injection classifiers, the existing safeguards and the remaining risks. After that review, a single switch grants or removes access for the whole organization: the **Enable for your team** toggle, found under Organization settings > Claude in Chrome.